**Scope-change code exchange in Linked billing hit a 5xx. How do I get the customer back to billable?**

Recovery in Claude Platform Linked billing (beta) takes up to two steps:

1. Send the customer to approve your OAuth app again, asking for the new scopes, for example `billing:attribution offline_access` if you were adding `offline_access`. Then run the code exchange for that approval.
2. If this second exchange returns `invalid_grant`, unlink the customer and have them link again.

The reason to act is that the failed exchange might already have ended the customer's earlier connection. Until a new exchange succeeds, the Claude API requests that you bill to the customer's organization are refused.